Before a lunch-and-learn, Ravi wants concrete evidence to show colleagues whether a grouping wrapper changes how Claude requests tools on a simple two-part question.

The Claude Cookbook recipe published March 5, 2025 recorded that comparison using the Anthropic Python SDK and `claude-sonnet-5-5`, with `tool_choice` set to `auto`. The question was "What's the weather and time in San Francisco?" It ran first with only `get_weather` and `get_time`, then again with `batch_tool` added, a meta-tool that wraps several calls into one. Both runs printed the same thing:

```
Tool: get_weather({'location': 'San Francisco, CA'})
Tool: get_time({'location': 'San Francisco, CA'})
```

In each case `claude-sonnet-5-5` called the two tools in parallel in one turn and did not use the wrapper. Ravi should present this as one recorded result: other prompts or models may produce a single call first and the second only after its result returns.